Three is the number of times Claude Code (v2.1.234 or later) will resume a task by itself after claude.ai usage limit resets before it stops doing so. A `/goal` or session-scoped scheduled task spanning several reset windows is held to the same cap. At that point you see `Automatic continue stopped after repeated usage-limit hits`. Sending a new prompt resets the count, as does choosing a wait in the menu where you decide the next step, which opens with `/rate-limit-options`.